**Q:** I pointed `sshClientPath` at `%LOCALAPPDATA%\Programs\Git\usr\bin\ssh.exe` on our Windows laptops and left `sshTransport` alone, since OpenSSH is the default now. Every SSH remote session in Claude Desktop fails. Why?

**A:** Leaving `sshTransport` alone is the cause. When `sshClientPath` names a per-user OpenSSH client, meaning a path that starts with `%LOCALAPPDATA%\`, Claude Desktop on Windows needs `sshTransport` set to `system-openssh`. If the key is unset, `auto`, or `builtin`, connections fail with the card "Ask your IT team to fix the configured SSH program". That card also appears when any condition for a per-user client doesn't hold, for example when machine policy (`HKLM\SOFTWARE\Policies\Claude`) lacks the unexpanded path as a `REG_SZ` value, or Claude Desktop runs with administrator rights. Per-user clients need Claude Desktop 4.4212.0 or later.